Where do the analyst's instructions live, and what gets created in the account? A research director asks this before letting her team run the Archil EDGAR demo from anthropics/claude-quickstarts, in which agents study SEC insider filings.

Two files define everything that the `ant apply` command creates. The agent comes from `agents/edgar-analyst.md`: its frontmatter is the configuration, and its prose is the system prompt that describes the data tables. The environment comes from `environments/self-hosted.yaml`. The command shows the plan first and creates both resources only once it is approved, so she can read both files and the plan beforehand.

The agent pins its tools this way:

```yaml
tools: [{type: agent_toolset_20260401}]
```

That is the toolset served by `ant beta:worker run`, the command that runs inside each session's sandbox.